**One result slot per call, several possible writers**

No tool call gets two result events on the stream of the thread that issued it, even though the client, the server and a script can each produce a custom tool result when async tools are on in Claude Managed Agents (beta). If your tool is still working and a result for its call is already visible, someone else wrote it. Once you have submitted yours, authorship is ambiguous: the `user.custom_tool_result` event that appears has the same call ID either way.